January 1, 2026 is the first date for which a Claude Enterprise organization can retrieve analytics data programmatically. A year-over-year comparison that needs figures from 2025 cannot be built from this data, because coverage begins on that day. The limit belongs to the Claude Enterprise Analytics API, whose endpoints live under `https://api.anthropic.com/v1/organizations/analytics/` and cover engagement, adoption, and cost.